**Bedrock plus async tools?**

*Claude Managed Agents on Amazon Bedrock. OK to set `async_tools` to enabled? Any other no-go setups?*

Leave it off on Amazon Bedrock. Async tools, which let an agent keep working while its tool calls run, should stay off in three platform or model situations:

1. The sessions run on Amazon Bedrock.
2. The sessions run on a self-hosted Claude Managed Agents server.
3. The model doesn't support async tools.

Read the second item closely, since a self-hosted server and a self-hosted sandbox are different things, and the item refers to the server. To leave the feature off, omit `async_tools` when you create the session. The supported models and platforms are covered in the docs at `https://platform.claude.com/docs/en/managed-agents/async-tools.md` and the pages linked from there.